Etsy sellers who want to watch their competition through Claude have four jobs covered by one marketplace plugin: keeping a saved set of shops to follow, checking the public sales, review and listing counts of those shops, browsing their most viewed listings, and spotting tags missing so far from the seller's own listing. The Claude marketplace offers this plugin under the name Competitor Shop Tracker for Etsy.